A research assistant at a geology lab, Tomasz, only cares about the documents his team's agent filed in its notes folder. His script downloads the entire listing and throws away every entry outside that folder.

The server can do this filtering. On the Claude API's beta List Memories endpoint, which lists the text documents (memories) in a memory store, the `path_prefix` query parameter returns only memories whose path starts with the given prefix. Tomasz passes `/notes/`:

```bash
curl "https://api.anthropic.com/v1/memory_stores/$MEMORY_STORE_ID/memories?path_prefix=/notes/" \
    -H 'anthropic-version: 2026-10-21' \
    -H 'anthropic-beta: agent-memory-2026-07-22' \
    -H "Authorization: Bearer $ANTHROPIC_API_KEY"
```

When he leaves the parameter out, the whole store is listed. One warning applies: the `path_prefix` value appears in request URLs, so it must not include secrets or personally identifiable information.